A genealogy of numbers feeds the dashboard at a market-research firm: its Claude API agent reads product reviews for hours, and a small script copies the top-level token counts from each response's `usage` into a chart. The agent uses compaction, a step that runs on the server side, and the analyst wonders whether the chart accounts for it.

A request that runs a server-side step such as compaction itemizes that step's tokens under `usage.iterations`. Reading the top-level counts alone is therefore not enough for those requests. The script should check whether the logged `usage` carries `iterations` and, when it does, add up the iterations to get the request's token figure. With that change, the day of logs used for cost profiling includes the compaction work, and savings estimates start from the right spend.